**Q: How does the daily version differ from the weekly one in StockPilot's weekly-report skill?**

The Daily report drops two of the weekly sections and puts actions first. According to the weekly-report skill in Anthropic's anthropics/cwc-workshops repository, it is a low-stock list that shows the action taken for each SKU, with one summary notification at the end. To get there from the weekly format, Claude drops the Open POs section, which lists open purchase orders, and the Forecast Risk section. The daily output then leads with the actions taken.